`anthropic.advisor` is the name that the advisor entry occupies in a Claude Managed Agents roster (beta header `managed-agents-2026-04-01`). The roster is the `multiagent.agents` list, and the advisor is the more capable model that the agent consults mid-turn. Because the entry holds that name, no specialist agent can be called `anthropic.advisor`. A roster is also limited to at most one advisor entry. The server enforces both rules at save time.